After a long afternoon comparing servers side by side, a QA tester named Tomás had a row of MCP Inspector web client tabs open. The newest one seemed frozen, yet no request had failed.

He had exhausted the browser's connection pool. Browsers allow six HTTP/1.1 connections per host, shared across all tabs of that origin, and each Inspector tab keeps one event stream open to the backend. Once the pool is used up, the browser queues further requests instead of failing them. A tab that detects this opens **Active Sessions**, the list of sessions the backend holds, with a **Browser connection limit reached** warning. That tab cannot operate properly until another Inspector tab is closed. Tomás closes one he no longer needs, the queued request completes, and the warning clears.